The test suite for an invoice-sorting app stubs Claude responses with `respx`. Following an upgrade to the `anthropic` Python SDK 1.x, the stubs no longer catch the SDK's requests. `respx` and `pytest-httpx` patch `httpx`, and 1.x uses the fork `httpx2`.

`httpx2.alias_httpx()` closes the gap by making `import httpx` resolve to `httpx2`, but it has to run before those tools and the test modules load. Under pytest, loading it as an early plugin gives that order. The developer creates one small file:

```python
# tests/_alias_httpx.py
import httpx2

httpx2.alias_httpx()
```

Then she registers it in `pyproject.toml`:

```toml
[tool.pytest.ini_options]
addopts = "-p tests._alias_httpx"
pythonpath = ["."]
```

With both settings in place, the alias is active before `respx` or `pytest-httpx` imports `httpx`, and the mocks see the SDK's requests again.